`com.anthropic:anthropic-java-google-cloud` is the Anthropic Java SDK dependency for Claude Models on Google Cloud (Anthropic managed). It provides `GoogleCloudBackend`, which is in beta and is created with `GoogleCloudBackend.builder()` or `GoogleCloudBackend.fromEnv()`. The `fromEnv()` method reads `ANTHROPIC_GOOGLE_CLOUD_WORKSPACE_ID`, `ANTHROPIC_GOOGLE_CLOUD_PROJECT` and Google Application Default Credentials. After the artifact is installed alongside `anthropic-java`, the backend is passed to the client builder:

```java
AnthropicClient client = AnthropicOkHttpClient.builder()
    .backend(GoogleCloudBackend.fromEnv())
    .build();
```